One line is shared by both values files of self-hosted Claude Managed Agents on Kubernetes. It holds the release's version, with your own version in place of `1.2.3`:

```yaml
release: 1.2.3
```

Take it from `cma-server-values.yaml` and add it to `cma-values.yaml`, or later `helm upgrade` runs on the sandboxes are refused. With the line in place, `helm install cma kubernetes/chart --namespace cma -f cma-values.yaml --wait` puts the dispatcher and sandbox pods in the namespace `cma`. The chart that this command installs is `cma-sandboxes`.